Priya is the only employment lawyer at a logistics company with staff in several states. Offer letters, terminations, handbook edits and overtime questions all reach her desk, and the answer often depends on where the employee works. She wants one tool for this mix of work that keeps track of her locations.

The Employment Counsel Plugin (`employment-legal`), in Anthropic's GitHub repository anthropics/claude-for-legal, is built for in-house employment law workflows. It covers hiring review, termination review, policy drafting, handbook updates and jurisdiction-aware wage and hour Q&A.

It handles the multi-state problem through a jurisdictional footprint, meaning the set of places where the company has employees. The plugin learns this footprint at cold-start, its first-run setup, so it knows which states the company is in and what is different about each. Priya starts with:

```
/employment-legal:cold-start-interview
```